# Questions and answers: variant rows and their status

These answers concern the variant manifest contract in Anthropic's claude-for-manufacturing plugin, which describes design variants passed from the `design-space-explore` skill to the `trade-study-report` skill.

**What must every row contain?**
There is one row per variant, and four fields are always required. `variant_id` is stable and traceable to its parameter set. `parameter_values` has one entry for each parameter named in the header's `parameters_varied` list. `status` records the outcome. `source_ref` says where the row's values came from.

**Which row fields can be left out?**
`analysis_results` is optional, and so is `document_ref`, which a hand-authored row does not have.

**What values does `status` take?**
It takes one of five: `generated`, `regeneration_failed`, `skipped`, `hand_authored` or `reused_existing`.

**When is `status_detail` needed?**
It is required whenever the status is anything other than `generated`. Its job is to say why the variant failed or was skipped.

**What does `reused_existing` mean?**
Version 4 of the contract introduced it. It marks a case where a variant document with the same name and the same parameter values was already there, left by a partial batch or a re-run, and was measured instead of being created a second time.

**How does the manifest account for variants that could not be generated because a parameter does not drive the model?**
The header's `parametric_check` object has a field called `requested_not_driving`. It names parameters that the engineer wanted to vary but that are not driving dimensions in the CAD model. Those variants cannot be generated, and the contract obliges the manifest to identify the parameters involved instead of quietly returning fewer rows.